An organization that sends Messages API traffic through Claude Models on Google Cloud (Anthropic managed), Claude Platform on AWS or the Claude API can handle Anthropic's Safety Cases with its own tools: finding each new case, reading the flagged messages and sending the team's response. All models are covered, and in each combination the status is beta. The interface that provides this is the Safety Cases API, which sits within the Compliance API.